`cover` in the Rootly plugin for Claude lets a user offer to cover someone else's on-call shift. It lists the upcoming shifts on a team or schedule, and it creates an override that places the user on the shift they choose. The plugin's listing marks it as a write action, and the override is created only after explicit confirmation.